Marta is writing a Windows tool for remote music teachers. The teacher's side needs buttons for turning on their own camera, their own sound, showing their screen and typing notes to students. She wants to know where each control lives.

In the Zoom Video SDK for Windows, these are the helpers, which control your own streams. The partner-built Zoom plugin's guide "SDK Architecture Pattern" (anthropics/knowledge-work-plugins) places them at Level 1 of the SDK's tree of singleton objects, directly under the root:

```cpp
IZoomVideoSDK* sdk = CreateZoomVideoSDKObj();

IZoomVideoSDKVideoHelper* videoHelper = sdk->getVideoHelper();
IZoomVideoSDKAudioHelper* audioHelper = sdk->getAudioHelper();
IZoomVideoSDKShareHelper* shareHelper = sdk->getShareHelper();
IZoomVideoSDKChatHelper* chatHelper = sdk->getChatHelper();
```

Marta wires her camera button to the video helper, her sound button to the audio helper, her screen button to the share helper and her notes box to the chat helper. She fetches each one from `sdk` rather than constructing it.